**Context window size in retrieval augmented generation**

Context window size determines how much retrieved information a model can use in retrieval augmented generation (RAG), the technique that lets Claude draw on sources such as internal knowledge bases or customer support documents. A larger context window enables better use of the retrieved content, and this affects the quality of the generated responses. The evaluation in the Claude Cookbook RAG guide, published July 2, 2024, described the relationship in these terms.